# Sizing exercise: four workloads against the Claude span content limit

With Full content, OpenTelemetry spans from the Claude API and the Anthropic SDK include prompts and responses, up to a limit per span. A span is one step of a trace. The default limit is 0.75 MB, unless you pick a partner platform as the destination's **Provider**, in which case the Console sets a limit that the platform accepts. The four workloads below assume the default.

**1. English chat of up to 200k tokens.** This fits in 0.75 MB. The default also stays below 1 MB, the request limit on many observability platforms and proxies.

**2. A request that fills a 1M-token context window.** It needs about 4 MB, more than five times the default. The SDK or the API shortens the content and marks the span with `anthropic.content.truncated` set to `true`. On a request span, the system prompt and the oldest messages are dropped first. To keep the text whole, raise or remove the limit, provided that your platform accepts payloads of that size.

**3. A tool that returns a very long result.** The same flag is set when the content exceeds the limit, but a tool span is cut from the other direction: blocks at the end of the result are dropped.

**4. Requests with screenshots and attached documents.** Spans show images and documents only as their type, so you will not find the files themselves in the trace.

One condition calls for a smaller limit in any of these workloads. Lower it if the platform, or a proxy in front of it, rejects large requests.